**`ultracode`, the dynamic-workflow trigger keyword in Claude Code**

`ultracode` is the keyword that triggers a dynamic workflow run when typed in a Claude Code prompt, where it is highlighted in violet. It replaced the earlier keyword `workflow` in version 2.1.160, released on June 2, 2026. After the rename, the word "workflow" stopped triggering a run, although asking for a workflow in your own words continued to work.